In a streamed Claude API request that uses server-side fallback (beta), the model named in the request is not always the one that finishes the answer, because a safety classifier refusal can send the request to a fallback model. The application can determine which model answered. It cannot learn from the response what settings that attempt resolved to, such as `thinking` or `output_config.effort`; the one exception is speed, reported in `usage.speed`.